After a restaurant owner authorizes a supply-ordering assistant to post in Slack, the backend holds a token, its expiry time and renewal details, and needs a shape to save them in. In Claude Managed Agents (beta), they become an OAuth credential in a vault, the store of logins for MCP tool servers. The credential's `auth` object has five parts: `type` set to `mcp_oauth`, the `mcp_server_url` of the server the login is for, the `access_token`, an `expires_at` timestamp, and a `refresh` block. In the Anthropic PHP SDK it is an array passed as `auth` to `$client->beta->vaults->credentials->create`:

```php
$auth = [
    'type' => 'mcp_oauth',
    'mcp_server_url' => 'https://mcp.slack.com/mcp',
    'access_token' => 'xoxp-...',
    'expires_at' => '2026-04-15T00:00:00Z',
    'refresh' => [
        'token_endpoint' => 'https://slack.com/api/oauth.v2.access',
        'client_id' => '1234567890.0987654321',
        'scope' => 'channels:read chat:write',
        'refresh_token' => 'xoxe-1-...',
        'token_endpoint_auth' => [
            'type' => 'client_secret_post',
            'client_secret' => 'abc123...',
        ],
    ],
];
```